**`guardrail` on Claude apps gateway Bedrock upstreams**

`guardrail: {id, version}` is a setting for Bedrock upstreams in the Claude apps gateway, introduced in Claude Code 2.1.281 (September 23, 2026). It identifies an Amazon Bedrock guardrail by `id` and `version`, and the gateway applies that guardrail to every request sent through those upstreams. The setting has an all-or-nothing rule: it must appear on all Bedrock upstreams or on none of them.